The MCPJam connector lets Claude launch evaluation runs for testing MCP (Model Context Protocol) servers in a user's MCPJam projects, and those runs use up resources. According to the connector's Claude marketplace listing, "Evaluation runs consume your organization's MCPJam credits or configured provider keys." The resources named belong to the organization: either its MCPJam credits or the provider keys it has configured.